A hook error during the Helm install of a Claude Enterprise MCP tunnel is resolved from the setup Job's log:

```bash
kubectl -n mcp-tunnel logs job/mcp-tunnel-setup
```

Look the message up among the setup errors, correct it, and then run setup again; the procedure for running setup again says when to use `helm uninstall`. If the Job's pod never started, `kubectl -n mcp-tunnel describe pod <pod>` names what to correct. Don't delete the `mcp-tunnel` Secret or its namespace, since the Secret can hold a certificate authority (CA) already on the tunnel.